A governance amendment proposal in the Model Context Protocol (MCP) project asks to change the project's governance structure, and only Lead Maintainers can make one. The proposal has four requirements. It must be submitted in writing with a clear rationale for the change. It must include the specific language that modifies the existing governance provisions. It must allow a comment period of at least five days before the vote. Finally, it must be decided by a recorded vote of the Core Maintainers, who drive MCP's overall direction.